"Did the test pass or not?" asks the developer of a CAD-file converter, staring at the output of a ping between two of the agent's pods. Self-hosted Claude Managed Agents on Kubernetes calls for this check because some network plugins let pings bypass network policies, so sandbox code can send data out in them. Using two running sandbox pods in which no session has run a command, ping the second from the `worker` container of the first:

```bash
kubectl -n cma exec <first-pod-name> -c worker -- ping -c 2 -W 2 <second-pod-address>
```

There are three outcomes. `100% packet loss` means that pings are blocked and the check is done. An answer means that pings must be blocked on each sandbox node, and the ping repeated. Any other error proves nothing, so fix its cause and run the test again.